**Q: Claude Opus 5.6 is for heavy coding work, so I figured `high` or above is the minimum. Correct?**

The recommended starting point is lower: `medium`, which is also the model's default. Claude Opus 5.6 is aimed at long-running agentic coding and knowledge work and supports all five effort levels (`low`, `medium`, `high`, `xhigh`, `max`), which set how many tokens it spends. Write `output_config={"effort": "medium"}` explicitly in your Python Messages API call, then test the other levels on your own tasks. Drop to `low` for tasks where quality holds up. Go higher only where the improvement in quality justifies the added cost.